The custom instructions in the Claude Academy example of a non-disclosure agreement (NDA) review Project give Claude five directions. Claude is to reference the NDA Review Standards Guide, the firm's reference document in Project knowledge, for every review. It applies a three-part comment structure: issue identification, risk level, and recommendation with alternative language. It also uses correct severity indicators, flags escalation triggers explicitly, and runs a quality checklist before delivering.